New to the support desk at a developer tools startup, Priya has been told that Claude can write help center drafts for her, but she doesn't know what to type. Some of her topics have ticket numbers and others are only questions she keeps hearing.

In Anthropic's customer-support plugin, the knowledge base skill is invoked as a slash command with one argument:

```
/kb-article <resolved issue, ticket reference, or topic description>
```

The argument can take any of those three forms, so a ticket number is not required. For a recurring question she can describe the topic:

```
/kb-article Common question: how to set up webhook notifications
```

When she has a ticket, she can cite it with a short summary, as in another of the skill's examples:

```
/kb-article Ticket #4521 — customer couldn't export data over 10k rows
```

Claude then drafts a knowledge base article from that input.